`created_at` on an `anthropic_access` event, the Access Transparency record of Anthropic personnel viewing content, is the time Anthropic recorded the event. Its counterpart `accessed_at` is the time of the access itself. Each is an RFC 3339 string. An event usually becomes visible in the Compliance API Activity Feed shortly after `created_at`, although it can lag, and `accessed_at` might be earlier than the moment of visibility.

```json
{
  "created_at": "2026-06-08T17:12:09.812446Z",
  "accessed_at": "2026-06-08T17:12:06.478035Z"
}
```